Not knowing which experiment to run next is one sign that a project has too little pinned down. Others are feeling paralyzed about where to begin, putting off commitment in the face of infinite options, and describing the goal in very broad words such as "impactful work in...". The Parameter Fixation Strategy skill, in the bio-research plugin of Anthropic's knowledge-work-plugins repository, lists these four as the marks of an under-constrained project.